# Tool Reference for the Hookify Configure Command

The configure command of the hookify plugin, in Anthropic's anthropics/claude-plugins-official repository, turns hookify rules on and off. Its `allowed-tools` frontmatter field lists `Glob`, `Read`, `Edit`, `AskUserQuestion` and `Skill`. The command's first instruction to Claude is to load the `hookify:writing-rules` skill and learn the rule format from it. The numbered steps that follow give these tools their roles:

| Tool | What the command tells Claude to do with it |
|---|---|
| `Glob` | Locate rule files with the pattern `.claude/hookify.*.local.md` |
| `Read` | Read a rule file's current content before editing it |
| `AskUserQuestion` | Let the user choose which rules to toggle |
| `Edit` | Rewrite the `enabled` value in each chosen file |

Between the search and the question, Claude is to read every rule file found and pull `name` and `enabled` from its frontmatter. The result is a list of rules with the state of each.

That list feeds the AskUserQuestion prompt. Its question is "Which rules would you like to enable or disable?", its header is "Configure", and it sets `"multiSelect": true` so that several rules can be picked in one pass. Options are labeled in this format:

```
{rule-name} (currently {enabled|disabled})
```

An example label is `warn-console-log (currently disabled)`. The description under a label is short and is drawn from the rule's message or pattern, such as "Warns about console.log in code".

Two edge cases involve these tools. An empty selection should lead Claude to say that no changes were made. A failure to read or write a file should lead Claude to name the specific error and propose manual editing as the fallback.